**`lifecycle[]` query parameter**

On the Claude API's beta List Models endpoint (`GET /v1/models`), `lifecycle[]` is an optional array that filters results to models in any of the given lifecycle stages. It accepts up to 3 values drawn from `active`, `deprecated` and `retired`. Without it, the list holds `active` and `deprecated` models, and `retired` models show up only when `retired` is requested explicitly.

```bash
curl -g "https://api.anthropic.com/v1/models?lifecycle[]=retired" \
    -H 'anthropic-version: 2026-10-21' \
    -H "Authorization: Bearer $ANTHROPIC_API_KEY"
```